# Worked example: a log file pasted as the first message

Dana opens a Claude Code session and pastes a very large build log as her first prompt. The API rejects it and reports token counts, so Claude Code answers in this form:

```text
Prompt is too long · the request is ~<request tokens> tokens (limit <limit>) and this conversation's own content is most of it. A single-exchange conversation cannot be compacted; start with less content (smaller files or pasted text).
```

Compaction summarizes earlier turns, and Dana has none. `/compact` replies `Not enough messages to compact.` in a conversation like this. Typing "try again" would not help. Claude Code skips its last-resort compaction when the content to carry forward has no model reply and under roughly 1,000 tokens of her own text. She runs `/clear` and resends only the failing portion of the log.

Her teammate Ravi gets a different single-exchange message, which says his conversation is small and `the rest is system prompt, tool definitions, and attachment content`. His remedy is fewer attached files or tools, or less starting context. He runs `/context`, which splits usage among system prompt, tools, memory files and messages. Next he drops the tool definitions of unused MCP servers with `/mcp disable <name>`, trims a long `CLAUDE.md`, and moves some instructions to path-scoped rules that load only when relevant.

Had the API sent no token counts, the message would have quoted the provider's error after `the provider said:`, or said that the size comes mostly from system prompt, tool definitions, or attachments.

In a conversation with earlier turns, either `/compact` or `/clear` is the usual recovery.